**Glossary: the audit vocabulary of a Claude Managed Agents memory store**

**Memory store.** Workspace-scoped persistent memory that survives across Managed Agents sessions. Its endpoints are in beta and use the header `anthropic-beta: agent-memory-2026-07-22`, which the SDK sets on `client.beta.memory_stores.*` calls.

**Memory.** One text document in a store, up to 100KB, with an ID that starts with `mem_`.

**Memory version.** An immutable snapshot recorded for each mutation in the store. An ID that starts with `memver_` identifies one. Versions are the feature to reach for when a developer needs to audit what changed in a store or to roll a memory back to an earlier state.

**`operation`.** The field on a version that names the kind of mutation. It holds one of three values: `created`, `modified` or `deleted`. A deletion is therefore recorded as a version just as an edit is.

**Version operations.** Three endpoints sit under `/v1/memory_stores/{memory_store_id}/memory_versions`. ListMemoryVersions enumerates snapshots, GetMemoryVersion fetches one, and RedactMemoryVersion clears a snapshot's text along with its hash, size and path.

**Audit filters.** The parameters that cut ListMemoryVersions down to the relevant part of the trail. Besides `memory_id`, they answer three kinds of question:

- For where a change came from, use `session_id` or `api_key_id`.
- For what sort of change it was, use `operation`.
- For when it happened, bound the window with `created_at_gte` and `created_at_lte`.

A request for every deletion recorded in a store looks like this:

```
GET /v1/memory_stores/{memory_store_id}/memory_versions?operation=deleted
```